**Flagging a failed or invalid call for Claude**

To let Claude know that a client tool broke, or that the call itself was invalid, your Claude API reply marks the result as an error while still pointing at the call's `id`:

```json
{
  "type": "tool_result",
  "tool_use_id": "toolu_01A09q90qw90lq917835lq9",
  "content": "ConnectionError: the weather service API is not available (HTTP 500)",
  "is_error": true
}
```

The flag is `is_error`. It can be left out, as can `content`, so a block holding only `type` and `tool_use_id` counts as a valid empty result.